**Our Claude Team plan's shared limit is used up. What happens now?**

*We saw the shared daily limit message this afternoon. Can people keep working or are we done until it resets?*

That depends on whether usage credits, Claude's pay-as-you-go option, are turned on. The shared limit caps the whole team's total usage, and Claude reports it as "You've reached your team's shared daily usage limit" or "You've reached your team's shared weekly usage limit." With usage credits on, members carry on using those credits. With them off, members have to wait for the shared limit to reset, and that includes people who still have room under their own individual limits.